**Still on Claude Sonnet 4.6: must I upgrade for async summaries?**

*We run `claude-sonnet-4-6` plus some Haiku. Full list, please.*

No upgrade is needed for Sonnet 4.6 on the Claude API. Background (async) compaction, the beta (`compact-2026-09-04`) that summarizes history while the conversation continues, supports:

- Sonnet: `claude-sonnet-5-6`, `claude-sonnet-5-5`, `claude-sonnet-5`, `claude-sonnet-4-6`
- Haiku: `claude-haiku-5-5`
- Opus: `claude-opus-5-6`, `claude-opus-5-5`, `claude-opus-5`, `claude-opus-4-8`, `claude-opus-4-7`, `claude-opus-4-6`
- Fable: `claude-fable-5-2`, `claude-fable-5-1`, `claude-fable-5`
- Mythos: `claude-mythos-5-2`, `claude-mythos-5-1`, `claude-mythos-5`, `claude-mythos-preview`

Claude Haiku 5.5 is the only Haiku model listed. Coverage varies by platform: Claude Sonnet 4.6 is offered for this feature on Amazon Bedrock `bedrock-runtime` through InvokeModel, but it is not among the models on Amazon Bedrock's Messages API outside `bedrock-runtime`.